To view a project's tasks together in the Claude tab's sidebar of a third-party (3P) Claude Desktop deployment, pin the project. Pinning took over this job as of version 19.9903.0, released on 2026-12-10. From that version on, the sidebar no longer had the grouping option called Group by > Project.